**Code review: `pause_turn` handling in a Claude Python SDK client**

The change adds support for `pause_turn`, the stop reason the Claude API might return when it pauses its server-side loop of server tool calls on a long turn.

```python
import anthropic

client = anthropic.Anthropic()
user_msg = {"role": "user", "content": "Search for quantum computing breakthroughs in 2025"}
tools = [{"type": "web_search_20250305", "name": "web_search", "max_uses": 10}]

response = client.messages.create(
    model="claude-opus-5-6", max_tokens=4096, messages=[user_msg], tools=tools
)

if response.stop_reason == "pause_turn":
    response = client.messages.create(
        model="claude-opus-5-6",
        max_tokens=4096,
        messages=[user_msg, {"role": "assistant", "content": response.content}],
        tools=tools,
    )
```

**Correct as written.** The check on `response.stop_reason` is right. The second call repeats the user message, adds the paused `response.content` untouched as the assistant message, and supplies identical tools.

**Change requested: handle repeated pauses.** The `if` covers one pause, yet the continued turn may return `pause_turn` again, and this code would treat that as final. Replace it with a loop that inspects `stop_reason` on each response and exits on any other value. Add a maximum number of continuations, the same safeguard a retry loop gets, and accumulate the paused responses in `messages`.

**Needed if code execution is added.** Responses from the code execution tool include a `container`. Whenever a paused response has one, the continuation has to send its ID back. Otherwise the API uses a new container, and the files produced earlier in the turn are lost.

**Needed if Resumable Messages is enabled.** This code does not use that beta feature. A request that does enable it continues a `pause_turn` response by means of the resumption token, and a continuation that enables it without a token can get a 400 error.